Refusals from the Claude API arrive with HTTP status 200. A refusal is what the API sends when a safety classifier declines a request, and it cuts the response off at one of two points: before any output is produced, or partway through the output. Since the status code signals success, error handlers never see it and automatic retries never fire, so detection needs its own code.